**Q: Which client classes does Zoom Rivet have?**

The rivet-sdk skill in the partner-built Zoom plugin lists six module clients in its Rivet architecture model: `ChatbotClient`, `TeamChatClient`, `Meetings*Client`, `Users*Client`, `Phone*Client` and `VideoSdkClient`. Three of those names are written with an asterisk standing in for part of the class name. The skill's own examples show what fills that gap in practice, with `UsersS2SAuthClient` matching `Users*Client` and `MeetingsS2SAuthClient` matching `Meetings*Client`. The chatbot, Team Chat and Video SDK clients appear under their full names, with no asterisk.